# Worked example: piloting Claude with a fundraising team

An operations director at a nonprofit has finished technical setup for Claude for nonprofits and is starting Activation, the rollout phase devoted to first users and early wins. She wants to begin with the fundraising team.

Her first move is to have Claude help with the planning. She sends this prompt:

```
Help me design a 30-day pilot plan for introducing Claude to our fundraising team. Include milestones, success metrics, and potential challenges.
```

Next she prepares a place to work. She creates shared projects and uploads Claude documentation. She then recruits champions, the team members who try Claude first and give feedback on the pilot. The recommended group is 3–5 people, and she settles on four.

Use cases come in a deliberate order. The recommended sequence opens with a horizontal productivity win, a use that helps people across departments rather than in just one. She picks summarizing meeting notes. Department-specific cases follow, so drafting donor letters becomes the second use case.

Three habits support the pilot:

- She sends a baseline survey to track progress and to record the use cases that people try.
- She launches a Slack channel for ongoing discussion. An organization that works in Teams would open a Teams channel instead.
- She schedules a 30-day retrospective, a meeting that looks back on the pilot and captures the lessons learned.